The developer's side of IAM assumed roles in Claude in Amazon Bedrock (`bedrock-mantle`) runs in a fixed order:

1. Authenticate through the corporate identity provider.
2. Assume the IAM role that an administrator configured.
3. Sign requests with the temporary credentials that AWS STS issues.

The session has a ceiling of 12 hours. Before any of this works, the administrator must have named the identity provider in the role's trust policy and granted `bedrock-mantle:CreateInference` on the allowed model ARNs.